"Do we really need a token vault and a renewal job?" asks the lead engineer of a veterinary practice app. The app drafts visit summaries with Claude, and each clinic is supposed to pay for its own usage. All of those calls leave from the company's own servers; nothing runs on a clinic's machines or in a sandbox.

For this design the answer is no. In Linked billing, the Claude Platform OAuth feature (a Beta Service) that lets a linked customer pay for requests, per-customer OAuth access tokens exist to limit what code you don't fully control can bill. When every request that bills a customer comes from your own back end, those credentials are unnecessary. The team bills each clinic as its operator service account instead. Per-clinic tokens would become relevant only if code outside its full control started calling Claude for one clinic.